# Questions after the prototype: Claude Agent SDK

The Claude Agent SDK is a standalone Python and TypeScript package that embeds Claude Code's autonomous agent loop in an application. These questions come up when an agent that works on a laptop has to become something other people use.

**Is there deployment guidance if my platform is serverless?**
Yes. "Hosting the Agent SDK" is Anthropic's guide for deploying an agent as a service, and it addresses serverless deployments as well as containers.

**Can my service keep agent sessions in its own backend?**
It can, through session storage. That feature exists for persisting sessions to a backend you choose, and it pairs with the hosting guidance when you deploy as a service. A session is identified by a session ID, which the final `ResultMessage` carries along with the final text, token usage, and cost.

**I understand one prompt producing one result. Where do I learn other loop designs?**
Read "Loop engineering: getting started with loops" on the Claude blog, at https://claude.com/blog/getting-started-with-loops. It is a practical guide to designing loops in Claude Code, and it moves from turn-based loops through to goal-based and proactive loops.

**What if I want the concepts without SDK details?**
"How Claude Code works" gives the broader conceptual picture of the agentic loop and is not specific to the SDK.

**Which should I read for which problem?**
Use the hosting guide for where the agent runs, session storage for where its sessions persist, and the loop engineering post for how the loop is designed.